A data engineer runs Python jobs and git inside a sandbox on Windows. Encrypted traffic is being terminated by the sandbox, and he wonders how those programs come to accept its certificate.

The Anthropic Sandbox Runtime (srt) handles this with its env-var trust layer, which tells programs through environment variables where to find a trust bundle. On Windows the layer covers clients that bring their own TLS stack: msys2 `curl`, git on its OpenSSL backend, Node and Python. The bundle is the same one that srt uses on macOS and Linux, and it reaches the sandbox through variables such as these:

```
NODE_EXTRA_CA_CERTS
SSL_CERT_FILE
CURL_CA_BUNDLE
GIT_SSL_CAINFO
CARGO_HTTP_CAINFO
```

A variable helps only if the file behind it can be opened. For that reason srt also adds the bundle path to the session's `allowRead` grant, which lets the sandbox account read it.